**Q: Where in the MCP repo are the rules for writing a SEP? I see two files that look relevant.**

Both are relevant, and they serve different purposes. SEP-1850, accepted on 2025-11-28, named two documents for the Model Context Protocol (MCP) proposal process, in which proposals are called SEPs:

- `docs/community/sep-guidelines.mdx` contains the instructions aimed at contributors.
- `seps/README.md` is the concise reference covering formatting, naming, sponsor responsibilities and acceptance criteria.

SEP-1850 required both documents to reflect its pull request-based workflow, where each SEP is a markdown file in the `seps/` directory, and to be kept in sync with each other. If you are submitting a proposal, the guidelines are written for you, and the README works as a quick check on format or naming.